The reference pages are finished, and a support tooling developer now has to let agents use them. She wants the pages to stay as they were built while questions come in, and she wants each answer to show where it came from.

The asking step of the knowledge-wiki quickstart (`managed-agents/knowledge-wiki` in anthropics/claude-quickstarts) works that way. Her agents mount the wiki read-only, so they consult it without writing to it. Each question gets its own Claude Managed Agents session, one session per question. The agents cite every fact in their answers.

The wiki they mount is the product of the earlier build step: plain markdown in a Managed Agents memory store, made by reading the corpus once, with provenance on every fact. Building and asking are the quickstart's two steps.